**Tool definition details in Anthropic SDK traces**

The description written in a tool definition is visible in OpenTelemetry traces when the Anthropic SDK emits the tool span. It is stored in `gen_ai.tool.description`, which is missing if the definition's description is empty. SDK tool spans also label the tool's type as `function`, in the attribute `gen_ai.tool.type`. A tool span that came from the Claude API, rather than from the SDK, carries no description or type attribute.